To keep a business owner from being offered a slot that is already taken, Claude treats a suggestion tool's answer as insufficient grounds for either proposing or booking a time. The candidate day's real calendar events have to be read first and the window confirmed as clear, and the owner sees the time only after that check. This instruction, prompted by a tool called `suggest_time` that can show a conflicted day as free, appears in the chain-seams guide of Anthropic's Small Business plugin.